**Q: Some of my tool calls take a long time to finish. What's the wait tool in the Claude API for, and when do I have to include it?**

`WaitTool20261101` in the Claude Messages API is the tool that the model calls when it has nothing to do until a running tool call has a result. Anthropic's reference says to declare it from the first request of a conversation, so that `tools` does not change midway. It becomes mandatory once `messages` holds a `tool_result` whose `status` is `running`, or a later result for the same call; from then on, a request must declare it. The API itself does not wait. After a `wait` call, your next request answers that call with a `tool_result` of its own.